A warehouse-automation developer is calling Claude from a small service with a bare HTTP client and no SDK. He has a credential but isn't sure which header should carry it or how to format the value.

For direct HTTP requests to the Claude API, the credential goes in `Authorization`, as the word `Bearer` followed by the token:

```
POST https://api.anthropic.com/v1/messages
Authorization: Bearer <token>
anthropic-version: 2026-10-21
content-type: application/json
```

The `<token>` may be either of two kinds: an access token, or a Developer API key. The same header format therefore works whichever one he holds. `Authorization` is required on requests that call Claude, with one exception: it can be left out when the request sets `x-api-key`, the legacy fallback header that accepts a Developer API key only.